**Agent sessions and federated connections in Claude Tag**

An agent session in Claude Tag, such as a Slack channel, is one where Claude acts under your organization's agent identity. Federated connections, the ones set up through Federated agent access, work only in these sessions. A personal session, such as a direct message with `@Claude`, runs under a person's own account, which leaves no agent identity for the token to name. No setting enables federated connections in personal sessions.